**Q: Can Claude pull an archived TurboOffice deal back out, or drop the price on a listing?**

Both tasks fall under the `deal` skill in the Turbooffice plugin for Claude. This skill is responsible for the deal itself in TurboOffice, plus its clients and its photos. With it you can archive a deal or take one out of the archive, and you can move a deal between stages, including under contract. Changing a listing's list price is part of the `deal` skill as well.